While a setup script runs on his laptop, a student notices that it installs a networking component he never asked for, and he wonders whether he can skip it.

The script is `kind-quickstart.sh` from the Kubernetes tier of the Claude Agent SDK hosting cookbook, and the component is Calico. It is needed. kind runs a local Kubernetes cluster in Docker, and its default CNI (the cluster's networking plugin), kindnet, doesn't enforce NetworkPolicy. The cookbook relies on a NetworkPolicy to stop agent pods from reaching arbitrary hosts, so the script installs Calico to make that rule take effect.

According to the cookbook, enforcement is on by default on GKE, EKS, AKS or any Calico or Cilium cluster, and its egress-lockdown check works there unchanged. Its deployment notes are more specific about two of these, naming GKE Dataplane V2 and EKS with the VPC CNI policy add-on.